`browserExternalPageTools`, `disableMobileSimulatorTools`, `disableBrowserExternalNavigation` and `disableRemotePreviewScripts` share a rule in Claude Desktop. A feature turned off with one of them in a computer's highest-ranked MDM (device management) policy or managed settings file stays off there, even when server-managed settings leave the key unset or allow the feature. The first three need Claude Desktop v4.4212.0 or later; `disableRemotePreviewScripts` needs v5.1231.0 or later for the Browser pane. A user-level `HKCU` registry value shouldn't be used for this.